**Q: I want my Zoom Team Chat bot to call someone else's API and save results. Is there an official sample that does both?**

Look at unsplash-chatbot (github.com/zoom/unsplash-chatbot). The Team Chat samples reference in the Zoom plugin, part of Anthropic's knowledge-work-plugins repository, describes it as an image search bot that integrates the third-party Unsplash API with database storage. Its listed features are the Unsplash integration itself, database persistence in SQLite or PostgreSQL, image search and display, and storage of user preferences. The reference recommends it specifically for learning external API integration patterns, and its overview table rates the Node.js sample as intermediate, best for "API integration + database."